Every time a hiker changes plans, a trail-guide app rebuilds the whole brief for its route-research helper. The developer stores the helper's earlier notes in a database and pastes them into a new request, just to ask, "What if they start a day later?"

Delegating to a subagent in Claude Managed Agents (beta) removes that bookkeeping. A subagent is an agent that the session's agent hands a task to, and it works in its own session thread with its own conversation history. That thread is persistent: the subagent retains everything from its previous turns, and the delegating agent can send it a follow-up message later. The thread stays available until it is archived.

Workflow runs behave differently. The agent can't send follow-up messages to a run's threads, and the server archives each one by the end of its run. The route research therefore belongs with a subagent.